**Reaching Statsig dashboards, layers, segments and Parameter Stores from Claude**

Dashboards, layers, segments, and Parameter Stores are Statsig products for which a Claude user can discover further supported operations, and the same holds for other Statsig products beyond those four. These operations come on top of the inspection of flags, experiments, dynamic configs, and metrics. The means of discovering them is the Statsig connector listed among the Claude marketplace plugins.